For year-end work on contractor payments when a connector is unavailable, the data has to come from reports that the user exports. A Xero user is asked for Xero's 1099 report or, as an alternative, a Payable Invoice Summary by contact. A Zoho Books user is asked for the Payments Made report by vendor. Claude makes these requests under the year-end path of the CSV fallback in tax-season-organizer, one of the skills in Anthropic's small-business plugin.